Crunchbase MCP, Crunchbase's private market data listing in the Claude marketplace, has tools beyond its two named families, the ones prefixed `cb_expert` and the ones prefixed `cb_list`. Six further tools complete the set that it exposes to AI tools and agents:

```
cb_entity_autocomplete
cb_entity_get
cb_search_query
cb_knowledge_center
cb_reference
cb_metering_get_state
```